# Decision guide: channel manager or Claude Tag admin?

Enterprise organizations that run Claude Tag in Slack have two ways to delegate work to someone who lacks the Owner role. Both are available on the Enterprise plan, and the choice depends on how far the person's responsibility reaches.

**Choose a channel manager when the job is setting up a specific channel.** A channel manager is a member of the Claude organization who sets up Claude in the channels assigned to them, and they are named one channel at a time. For an assigned channel, the manager sets the default model, adds repositories, manages credentials and plugins in the channel's bundle, and edits channel instructions. Every other setting at `claude.ai/admin-settings/claude-tag` stays with Owners.

**Choose the Claude Tag Admin permission when the job is broader.** This permission delegates most of the settings that a channel manager can't touch. It lives in custom roles, under **Product controls** in the role editor, and an Owner sets it up. A member whose custom role includes it is a Claude Tag admin.

| Need | Fit |
| :- | :- |
| A team lead wants to pick the default model for their own channel | Channel manager |
| An engineer should edit one channel's instructions and add repositories to it | Channel manager |
| An IT specialist administers Claude Tag across workspaces and channels | Claude Tag admin |

**Combine the two when an admin should appoint managers.** An Owner can add or remove channel managers. A Claude Tag admin can do it only if the same role also sets **Identity & Access** to **Can manage**; the **Claude Tag Admin** permission alone is not enough.